The Okta org authorization server cannot be used for Workload Identity Federation with the Claude API. Its token endpoint is `/oauth2/v1/token`, recognizable by the absence of an authorization server ID in the path. Okta does not publish signing keys for tokens that this server issues directly, so no external party can validate them. Federation therefore requires an Okta custom authorization server, and the `default` server counts as one.